**Ten seconds after I deleted the MCP entry from an agent, its last token still passed at our gateway. Bug in self-hosted Claude Managed Agents?**

That is expected. Removing the MCP server entry from the agent, or archiving the agent, stops the agent's tokens, but neither action invalidates a token that was already sent. Such a token stays valid until its `exp`, which is at most 5 minutes by default.

The agent token is the short-lived JWT that names the agent to an MCP server or gateway. Your Managed Agents server signs a new one for each tool listing or tool call, so once the entry is gone, what remains usable is only the tokens already sent, each until it expires.